**Worked example: qualifying four event attendees**

Suppose a seller using the Common Room plugin pastes four rows from an event sign-in sheet and gives no search criteria. A pasted list of emails, LinkedIn URLs or domains is what puts the plugin's prospect skill into List Mode. The rows below are hypothetical, and none is in Common Room yet.

- Row A has only the domain example.com.
- Row B has a full name and the company domain example.org.
- Row C has only a LinkedIn URL.
- Row D has only a person's name.

Under the skill's instructions, Claude picks one identifier per row. Row D has no email, LinkedIn URL or domain, so Claude reports it and does not guess one from the name.

Row B can be searched as a `ProspectorContact` using `fullName` and `companyDomain`. If that search finds nobody, the row is kept and labeled. Row C is marked "not looked up", since Common Room's Prospector cannot be searched by a LinkedIn URL or an email alone.

Fit is then rated Strong, Possible, Poor or Unknown. The yardstick is the seller's criteria or the ICP, meaning who the seller's company sells to, taken from the company context. Each rating names the one or two fields behind it, such as `employees` and `subIndustry` for Row A. A company name alone is never enough to score from.

The results appear with counts, Strong rows at the top, under this header:

| Name / Company | Identifier | In CR? | Fit | Why | Proposed action |
|---|---|---|---|---|---|